After an organization deploys a plugin marketplace allowlist to Claude Code, `@skills-dir` plugins stop loading from `~/.claude/skills/` and from a project's `.claude/skills/`. This happens with any `strictKnownMarketplaces` value, an empty array included. Restoring them takes two things: `strictPluginOnlyCustomization` must stay unset, and the allowlist needs the field-less `skills-dir` entry, which means nothing outside this key and `blockedMarketplaces`.

```json
{
  "strictKnownMarketplaces": [
    { "source": "skills-dir" }
  ]
}
```